"We'll enter our best guesses and tweak them once riders' data shows up." That is the plan at a bike-share operator whose developer isn't sure of the token path for a fleet-status MCP server behind an MCP tunnel in Claude Enterprise.

Trial and error is costly here. The values in **Tunnel OAuth configuration**, the connector setting that holds the issuer, endpoints, and scopes for OAuth sign-in, are fixed once an Owner adds the connector. The only way to correct one is to remove the connector and add it again, and after a removal each member has to connect again.

So the developer checks everything before handing it over: each path is compared with the authorization server's metadata, from which it should be copied unchanged, and **Registration endpoint (optional)** is confirmed as filled for dynamic client registration or blank for the operator's own OAuth client.